**Enums in tool schemas: out-of-range values**

An enum in a tool's schema lists the allowed values for a parameter. In tool use on the Claude API, Claude may pass a value outside that list, and the likely causes are that strict mode (`strict: true`) is missing or that the enum is too large. Two fixes apply. The developer can shrink the enum, or add `input_examples` to the tool that show valid choices.